**`MockTicketing`**

`MockTicketing`, found in `api/mock_ticketing.py`, is the `StorefrontBackend` of the entertainment example (ACME Tickets) in anthropics/commerce-agents, meaning it is the mock backend behind the buyer-facing storefront. It treats the session's live ticket holds as the cart. Its `get_disclosure` method itemizes the fees, and each resale row it returns carries a value score.